Whoever maintains a remote MCP server might add or remove a tool while a conversation with Claude Fable 5.2 is still in progress. If the application uses the MCP connector (beta), its following request can fail with a 400, because that model treats the change as an edit to the conversation's history. Claude Mythos 5.2, Claude Opus 5.6 and Claude Sonnet 5.6 behave the same way. For code running on the Claude API or Claude Models on Google Cloud (Anthropic managed), the remedy is to pin the tool list with beta `mcp-client-2026-09-15`.